Developers looking for server-to-server (S2S) OAuth implementation details for Zoom are directed to Zoom's official samples: the GitHub repositories zoom/server-to-server-oauth-token, zoom/server-to-server-oauth-starter-api, zoom/oauth-sample-app and zoom/user-level-oauth-starter. They are also referred to a concepts file, linked by the relative path `../concepts/oauth-flows.md`. These pointers, with no code alongside them, make up the whole of `s2s-oauth-basic.md`, the example titled "S2s Oauth Basic" in the oauth skill of the Zoom plugin, a partner-built Claude plugin kept in the anthropics/knowledge-work-plugins repository on GitHub.